**No single best chunking strategy**

A chunking strategy is the method used to break documents into pieces for a RAG (Retrieval Augmented Generation) pipeline built with the Claude API, and no single one is best. The right choice among size-based, structure-based, semantic-based and sentence-based chunking depends on three things: the specific documents, the use case, and the trade-off you are willing to make between implementation complexity and chunk quality.